**An old internal wiki page shows a preview header and block names for swapping Claude's tools between turns. Safe to copy into a new service?**

Skip it. The header and block shapes from earlier previews are deprecated. Current code uses `tool_addition` and `tool_removal` blocks with beta header `inline-tools-2026-09-15` or `mid-conversation-tool-changes-2026-07-01`; the second works by reference only and is the sole option on Bedrock Mantle and Vertex. The SDKs type these blocks on `client.beta.messages`. In Python:

```python
client.beta.messages.create(
    model="claude-opus-5-6", max_tokens=1024,
    betas=["inline-tools-2026-09-15"],
    tools=tools,
    messages=[..., {"role": "system", "content": [
        {"type": "tool_addition", "tool": {"type": "tool_reference", "name": "get_forecast"}},
    ]}],
)
```

A tool added by reference, like `get_forecast` here, must already be declared in `tools`, with `"defer_loading": True` if it starts hidden.